Amara reviews pull requests for a React app and keeps finding leftover debug lines, unsafe HTML writes and edits to build output. She would like starting patterns for catching these as Claude edits files.

Rules with `event: file` in the hookify plugin match Edit, Write and MultiEdit operations. The writing-hookify-rules skill, in Anthropic's claude-plugins-official repository, lists common patterns in four groups. Debug code: `console\.log\(`, `debugger`, `print\(`. Security risks: `eval\(`, `innerHTML\s*=`, `dangerouslySetInnerHTML`. Sensitive files: `\.env$`, `credentials`, `\.pem$`. Generated files: `node_modules/`, `dist/`, `build/`.

The skill's example joins three of them:

```markdown
---
event: file
pattern: console\.log\(|eval\(|innerHTML\s*=
---

Potentially problematic code pattern detected!
```

A simple `pattern` on a file event matches `new_text`, so to test a path Amara uses a condition on `file_path`.